"Building on the Claude Platform: Claude Fable 5 and model orchestration patterns" is an Anthropic webinar available on demand. It gives developers a framework for two connected decisions: how to use Claude Fable as an advisor, meaning the model that sets strategy while another model does the work, and when to delegate tasks out to other models. The speakers are Brad Abrams, a Product Manager at Anthropic, and Jeremy Hadfield, who works in Applied AI at Anthropic.